A project manager at a construction firm, Lakshmi, keeps months of recorded site meetings and relies on them when a contractor remembers a deadline differently. She would like an AI assistant to look things up for her, but she has one worry: could it rewrite a summary or tidy away a transcript by mistake?

Her recordings are in Vylo, the meeting-memory product that records meetings and writes English notes. The Vylo listing in the Claude marketplace answers her directly: "Read-only: Claude can see your meetings, summaries and transcripts, and can change nothing." Read-only means the connection allows viewing and no editing. Once Lakshmi connects Vylo to Claude, three kinds of material become visible to Claude: her meetings, their summaries and their transcripts. Claude cannot alter any of them, and that also means she cannot ask Claude to correct a summary through this connection.